Memory versions record the history of a Claude Managed Agents memory store, the beta feature that holds an agent's text documents across sessions. Each change to a memory, meaning one path-addressed document in the store, produces a new version, and versions are immutable. They serve two purposes for everything the agent writes: they form an audit trail, and they allow point-in-time recovery.